**I've been assuming that public tokens and secrets get the same set of tools in the Stytch plugin for Claude. Do they?**

No, the two sets differ. The Stytch MCP Server, which the plugin provides so that AI assistants can manage a Stytch Project programmatically, has three tools for public tokens: `createPublicToken`, `getAllPublicTokens` and `deletePublicToken`. For secrets it has two: `createSecret` and `deleteSecret`. Both kinds of item can therefore be created and deleted, but only public tokens have a tool named for retrieving them all. Neither set includes an update tool, unlike the server's Redirect URL and Email Template tools, which do have one.